**Four slips to avoid while two Compose projects serve one MCP tunnel**

The no-gap change for a Claude Enterprise MCP tunnel on a single Docker Compose host runs a second Compose project beside the first until the new one is proven. These errors break the procedure.

**Switching terminals partway.** The project names live in shell variables:

```bash
OLD=$(docker compose config | sed -n 's/^name: //p'); NEW=mcp-tunnel-$(date +%s)
```

Later commands select a project with `-p "${NEW:?}"` or `-p "${OLD:?}"`, so run every step in one shell, in the install's deployment directory.

**Trusting one successful tool call.** After the new tunnel client connects, either project can take a call, so a good answer in Claude may have come through the first project. Keep making tool calls until the new project's own proxy log has the evidence:

```bash
docker compose -p "${NEW:?}" logs mcp-proxy
```

You need `request completed` with status `200` or `202`. A single failed call means that the first project must not be stopped.

**Retrying on top of a failed attempt.** When the check fails for the new proxy, the new tunnel client or the tool-call test, remove the new project before another try:

```bash
docker compose -p "${NEW:?}" down
```

**Leaving a bad edit on disk.** Removing the new project doesn't make the first one safe. The two projects read the same files, and the first project reads the faulty edit when it restarts. Undo the edit or correct it immediately, even if the next attempt is planned for another day.